An internal tools team at a furniture manufacturer built its own extension for Claude Desktop and has been emailing the file to coworkers one at a time.

An Owner or Primary Owner on a Team or Enterprise plan can deploy it across the organization as a custom extension. The upload is an MCP Bundle (MCPB), a file ending in .mcpb, and the `name` field in its manifest.json must not overlap with any existing MCPB.

1. Go to Organization settings > Connectors > Desktop.
2. Click "Add custom extension" and select the .mcpb file in the file picker.
3. Find the extension under Custom team extensions.
4. Click "..." and then "Add to team".

The last step adds the extension to the desktop extension allowlist, the organization's list of permitted extensions, and enables it for the team.